A write-up of an earnings beat needs to tell the reader how large the beat was and what caused it, and a bold headline carries both. The paragraph underneath states the gap in dollars and percent twice, once against the analyst's estimate and once against consensus. It then sets the driver's growth beside the forecast, as in direct-to-consumer channels that "grew 18% YoY (vs. our 12% estimate)", and reports the reasons management gave. Those numbers are sample figures from the example format in Step 5 of the earnings-analysis skill, part of the earnings-reviewer plugin in Anthropic's financial-services repository.